**Q: I don't know the Managed Agents vocabulary yet. Does launch-your-agent use the official terms, and do I get to review the plan before it builds anything?**

Anthropic's launch-your-agent skill for Claude Code keeps the real names of Claude Managed Agents (CMA) primitives: Outcome, Deployment, Vault, Memory store and Evals. It says Outcome and not "definition of done", and Deployment and not "schedule". Each name comes with a plain gloss on first use.

You do review the plan. Before building, the skill reads back a "CMA-shaped brief" with three parts: a primitives table, a v1/v2 section for later versions and an eval table. You approve the brief through AskUserQuestion, which the skill also uses for enumerable choices in its interview.